Halfway through laying out a screen for an Atlassian Forge app, a front-end developer named Aiko keeps stopping to check two references: the platform's documentation and Atlassian's design system. She would like a way to look both up as part of her work with Claude.

The Atlassian Forge Skills plugin provides lookups of exactly these two resources, the Forge docs and the Atlassian Design System. The lookups happen via MCP. The plugin, which is listed in the Claude marketplace, has two parts, a set of Forge-focused skills and an MCP configuration for Atlassian Forge, and its description ties the lookups to MCP: "Forge docs and Atlassian Design System lookups via MCP".

Aiko can get the lookups by installing Atlassian Forge Skills from its page in the Claude marketplace.